**How do I know a computer is done moving from our cloud provider to Claude Enterprise, and can I clean up afterward?**

Read `history-import-status.json`, the status file that Claude Desktop 4.16336.0 and later writes for each user. Each entry under `imports` covers one account and organization. An entry has finished when its `state` is `complete` or `nothing_to_copy`. The computer has finished when it has at least one entry for your organization and every one of those entries has finished.

Hold off on cleanup, though. Keep the `importThirdPartyHistoryIntoOrgUUID` policy key deployed, and keep the Claude (third-party) data, meaning the data from the app that ran on your cloud provider. Keep both even when an entry's `gaps` list is empty, because **Settings > Privacy > Import** needs both.